A thesis supervisor's assistant ran the comment helper on a student's Word chapter, saw it finish, and opened the file. No note appeared beside the text. The likely explanation is a missing final step.

In the docx skill of the anthropics/skills GitHub repository, `scripts/comment.py` first writes the comment files. It then prints a snippet made of three XML elements: `<w:commentRangeStart>`, `<w:commentRangeEnd>` and `<w:commentReference>`. That snippet is meant to be added to `word/document.xml`, and it is what anchors the comment to specific text. Until those markers are placed, the comment exists but is not visible.

The fix is to take the printed snippet and add it to `word/document.xml` for the passage the supervisor meant. The skill prefers running the script on an already-unpacked directory when markers are being placed too, since that saves one unzip/rezip cycle.